**Three questions to ask about an address a sandbox shouldn't reach**

Does the network plugin enforce policies for the address's IP version, including IPv6? Does one of your own network policies or host firewall rules open the address? Is it a DNS server on the node? These are the common reasons a self-hosted Claude Managed Agents sandbox on Kubernetes fails a startup check. The matching remedies are to enforce the policies, exclude sandboxes from the rule, or turn off the node's DNS server. You find the address in the log of the sandbox's `worker` container, right after the words `refusing to start: this pod can still reach`.